**Enabling a Claude model in a Google Cloud project**

Each Claude model that a team plans to use on the Google managed service is switched on from its own card. In the Google Cloud console, go to Model Garden, open the model's card, click Enable, and repeat for every other model. The person clicking Enable must hold a specific role in Identity and Access Management (IAM): `roles/consumerprocurement.entitlementManager`, named Consumer Procurement Entitlement Manager.